A cloud administrator at a university wants to isolate, watch and limit what her developers spend on Claude Code, using billing tools she already has. Google Cloud offers four native billing capabilities that apply to Claude spend. Per-project billing lets her host a dedicated project for Claude Code, a clean way to track its costs. Billing budgets and alerts notify her as actual spend crosses thresholds that she defines. Spend caps, which are in Preview as of Anthropic's October 27, 2026 article on Claude Code costs, enforce a service-level Google Cloud spend budget, and she can lift the cap manually. BigQuery exports let her analyze Claude spend alongside the rest of the university's cloud costs. Alerts tell her when a threshold is crossed, while the spend cap is the tool that enforces a budget.